On its first run, the setup script for a ski resort's lift-operations agent worked. On the second run, with revised opening hours, the same call failed, although the developer expected the new text to replace the old.

The script writes to a Claude Managed Agents memory store, a public-beta collection of text files that persists across sessions (header `agent-memory-2026-07-22`). `memories.create` does not overwrite. When the path already holds a memory, the call fails with `409` (`memory_path_conflict_error`), and the error includes `conflicting_memory_id`, the ID of the memory that is already there.

Changing existing content is the job of `memories.update`, which takes the memory's ID. In Python, with `existing_id` set to the `conflicting_memory_id` value:

```python
client.beta.memory_stores.memories.update(
    existing_id,
    memory_store_id=store.id,
    content="Summit lift opens at 08:30.",
)
```

The script keeps `create` for paths that are still free.